The example serious adverse event (SAE) definition in Section 8.3.2 of the NIH/FDA clinical protocol template, part of Anthropic's clinical-trial-protocol skill, illustrates which important medical events may be considered serious even without death, a threat to life or hospitalization. Its examples are allergic bronchospasm requiring intensive treatment in an emergency room or at home, blood dyscrasias or convulsions that do not result in inpatient hospitalization, and the development of drug dependency or drug abuse.